**Is `request_uri` itself the address I redirect to? It starts with `urn:` and my browser can't open it. (Sign in with Claude, Python.)**

It's a query parameter. After a pushed authorization request succeeds, build the authorize URL from your client ID and the `request_uri`:

```python
from urllib.parse import urlencode

AUTH = "https://auth.claude.com"

def authorize_url(par: dict) -> str:
    query = urlencode({"client_id": CLIENT_ID, "request_uri": par["request_uri"]})
    return f"{AUTH}/oauth/authorize?{query}"
```

Answer the user's click with a 302 to that URL. The browser carries those two parameters and nothing more. The callback check, code exchange and ID token validation (Steps 2 to 4) then use the `state`, `nonce` and code verifier that your back end stored. Sign in with Claude is a beta service, so endpoints can change.